**Our org has zero data retention on the Claude API. I assumed that if we pointed our code at Opus 5.6 without being eligible, it would just quietly start retaining data. Is that how it works?**

No, the requests fail instead. On the Claude API, if you have zero data retention (ZDR) and aren't eligible to use ZDR with Claude Opus 5.6, your requests to that model return an error. They keep returning an error until you turn data retention on.

Anthropic described this behavior in its changelog entry of Dec 21, 2026, which announced that Claude Opus 5.6 (`claude-opus-5-6`) requires data retention by default. The error applies when both conditions hold: you have ZDR, and you aren't eligible to use it with Claude Opus 5.6.